**How quote-build obtains labor, burden and margin rates**

Claude for Manufacturing is a plugin in Anthropic's `claude-plugins-official` GitHub repository, published as a reference implementation that is not actively maintained. Its quote-build skill prices make-to-order jobs through a cost buildup, a line-by-line derivation in which every figure carries its source and its assumption. Several of those lines depend on the plant's labor, burden and margin rates, where the burden rate is the rate that covers a machine's cost of ownership.

The skill does not ask for these rates each time a quote is built. They are commercially sensitive, yet the plugin's `onboarding` skill records the actual values rather than a pointer to the person who holds them. At quote time each rate is looked up in the order laid down under "Resolving a rate" in `shared/secret-config.md`:

1. The `MFG_*` variable, if it is set.
2. A confirmed rate in the plant profile.
3. A placeholder in the plant profile.
4. Nothing, which blocks the cost line that needs the rate.

A placeholder at the third step is a value recorded at onboarding, together with its assumption, because the person answering did not know the real figure. Claude prices on it and labels each affected line, and the sheet itself, "placeholder rate — not confirmed". The plant supplied that number and has seen it, so it stands as the plant's number until the real one arrives.

Sensitivity in this design concerns where a rate is stored and who sees it. The skill itself uses the value: the burden rate is multiplied by hours and displayed on the internal cost-basis sheet, since the estimator needs that basis to defend the quote. The customer-facing quote never carries it. In conversation Claude does not restate it unprompted, and when it has to be mentioned it is confirmed by name, not by value.